**Q: As an Owner, if I enable the Gmail connector myself, it falls under our BAA, doesn't it?**

It doesn't. In a Claude Enterprise organization with the HIPAA configuration applied to Claude Code and Cowork (local mode, on a member's own computer), the Business Associate Agreement (BAA) doesn't cover the following, even after an Owner turns them on:

- **Connectors**, including Google Drive, Gmail, Google Calendar, and custom connectors. Each is turned on separately in **Organization settings > Connectors**.
- **The built-in GitHub integration**, turned on in that same place.
- **Desktop extensions**, each added to the **Desktop extension allowlist** in **Organization settings > Connectors**.
- **Claude in Chrome**, turned on in **Organization settings > Claude in Chrome**.

All of them start off. Once they are enabled, members must keep protected health information (PHI) out of them.